**I always echo Claude's assistant turns back whole and answer every `tool_use` with a `tool_result`. That rule still holds when the turn has fallback blocks in it, right?**

Not entirely. In the beta Messages API (`POST /v1/messages`), a `fallback` block separates content produced before a fallback hop from content produced after it. When you return an assistant turn that contains such blocks, some of the blocks that come before the turn's final `fallback` block must be left out.

That changes your tool handling as well. If a `tool_use` block is among those you left out, do not send a `tool_result` for it. The `fallback` block itself is not something to trim: keep it in its original position. Anthropic's refusals and fallback guide explains which blocks to keep.